Turning parallel tool use off and letting Claude's scripts call your tools are two choices that do not combine on the Claude API. The second choice is programmatic tool calling, which cuts model round trips by having code in the code execution container (`code_execution_20260120` or a later version) make the tool calls. When moving a multi-tool workflow onto it, review the request settings carried over from the old version. The one to remove is `disable_parallel_tool_use: true`, since programmatic calling does not support it.